**Inventory exercise: mapping each workload to its WIF token for the Claude API**

Before adopting Workload Identity Federation (WIF) for the Claude API, list every workload and write down what already issues its identity. WIF builds on that answer: the identity token comes from a provider you operate, and it has a short lifetime. SPIFFE implementations (SPIRE among them), Okta and self-managed Kubernetes clusters can all act as that provider.

A filled-in inventory might look like this:

| Workload | Runs on | Existing identity system | What WIF accepts |
|---|---|---|---|
| Report generator | Virtual machine with SPIRE Agent | SPIRE | JWT-SVID |
| Ticket classifier | Self-managed cluster, SPIRE Agent serving pods | SPIRE | JWT-SVID |
| Log annotator | Self-managed cluster, no SPIRE | Kubernetes | Projected service account token |
| Catalog sync job | Registered as an Okta service application | Okta | Okta service application identity |

The two cluster rows differ on a single point. With SPIRE Agent running for its pods, a self-managed cluster can use JWT-SVIDs, which are signed JSON Web Tokens whose `sub` claim is the workload's SPIFFE ID. A cluster that does not run SPIRE uses its own projected service account tokens instead.

For the SPIRE rows, add two more columns. The first is the trust domain, because each SPIRE trust domain has its own signing keys and is registered as a separate federation issuer. The second is the SPIFFE ID, which feeds the `subject_prefix` matcher of the federation rule. The full ID with no trailing `*` pins the rule to one workload, whereas `spiffe://prod.example.com/*` matches every workload in that trust domain. Require `audience` on each of these rules too, since a rule without it accepts JWT-SVIDs issued for any audience.